**Questions and answers on the tools and data in Reddit MCP Buddy**

*How many tools does Reddit MCP Buddy have, and what are they called?*
There are five: `browse_subreddit`, `search_reddit`, `get_post_details`, `user_analysis` and `reddit_explain`. They appear under "Tools" in the plugin's Claude marketplace listing, which presents it as a way to work with Reddit in Claude Desktop.

*Can it show the comments on a post?*
Yes. Getting full post details, comments included, is one of the plugin's key features, and the tool name `get_post_details` matches it.

*What can it report about a Reddit user?*
It analyzes user profiles with karma (a user's score on Reddit) and post history. The corresponding tool name is `user_analysis`.

*Does it help newcomers to Reddit?*
One listed feature is understanding Reddit culture and terminology, which lines up with the tool named `reddit_explain`.

*What does the listing claim about the data returned?*
Under the label "Clean Data," it says that the plugin returns real Reddit data only and includes no fake metrics.

*What does it claim about speed?*
The listing credits intelligent caching, the reuse of stored results, for fast responses, and calls this feature "Smart Caching." It does not state a response time.